`CreateCommentSchema` in the Canopy build plan (`prompts/canopy/BUILD_PLAN.md`, Anthropic's archived `riv2025-long-horizon-coding-agent-demo` repository) is the Zod schema for adding a comment to an issue in the JIRA-like Canopy app. It requires a UUID `issueId` and a non-empty `body`. The full `CommentSchema` adds `id`, `authorId` and `isEdited` (default false), and merges `TimestampFields` for the `createdAt` and `updatedAt` timestamps.

```typescript
export const CreateCommentSchema = z.object({
  issueId: z.string().uuid(),
  body: z.string().min(1),
});

export const CommentSchema = CreateCommentSchema.extend({
  id: z.string().uuid(),
  authorId: z.string().uuid(),
  isEdited: z.boolean().default(false),
}).merge(TimestampFields);
```